The company Explore page in Claude addresses duplicated work, according to Anthropic's December 9, 2026 announcement. Anthropic noted that when someone at work makes something with Claude, it tends to stay with that person and whoever they shared it with directly. A person on another team may then end up making the same thing. With Explore, that person can look there first and build on the original artifact, the term for a dashboard, calculator or similar item made by describing it to Claude.